**I assumed a plugin script should fail if the user never created the `.local.md` settings file. Isn't that what the complete example in plugin-dev's parsing reference does?**

No. The complete example in `parsing-techniques.md`, from the plugin-settings skill of Anthropic's plugin-dev toolkit for Claude Code, does not treat a missing settings file as an error. It tests for the file, and when nothing is there it assigns hard-coded defaults and carries on:

```bash
SETTINGS_FILE=".claude/my-plugin.local.md"

if [[ ! -f "$SETTINGS_FILE" ]]; then
  # Use defaults
  ENABLED=true
  MODE=standard
  MAX_SIZE=1000000
else
  # Parse frontmatter
  FRONTMATTER=$(sed -n '/^---$/,/^---$/{ /^---$/d; p; }' "$SETTINGS_FILE")
fi
```

With the sample values, a user who has no settings file gets an enabled plugin in `standard` mode with a maximum size of 1000000. Parsing happens only in the `else` branch, when the file exists.